Marcus manages IT for a property developer. He gave the leasing team's role the most open setting for Slack in Claude, yet they must still confirm every action.

The limit comes from the organization-wide tool policy on the Claude Enterprise plan. This per-tool policy, set for each connector under Organization settings > Connectors, is the ceiling. For each tool, Claude compares the member's custom role grant to the policy and applies the stricter of the two. Role grants can narrow access within the policy but can never widen it past the policy.

Here the policy is "Always ask" and the role grant is "Always allow," so the effective ceiling is "Always ask." A policy of "Blocked" would block the tool under any grant. To remove the limit, the policy for those tools must become "Always allow," after which other custom roles can be narrowed on their Connectors tab.